**Picking one number to judge a retriever**

Sometimes a team wants one figure for retrieval quality rather than separate readings for precision and recall. Perhaps fetching irrelevant chunks (false positives) and overlooking correct ones (false negatives) are both concerns, or the class distribution is uneven. For these cases the Claude Cookbook's retrieval augmented generation (RAG) guide points to the harmonic mean of precision and recall, known as the F1 score.